A slow first response after introducing a JSON schema to a Claude API request is expected: the schema is being compiled, and the result is then cached for 24 hours for requests that repeat it. Reuse does not rule out a fresh compile on Claude Opus 5.6 or Claude Sonnet 5.6, where an already seen JSON output schema may be compiled once more. When that happens often, a 429 or 529 error can come back. All of this is the schema compilation step of structured outputs, the feature that constrains Claude's responses to a schema.